**`<color>_FOR_SUBAGENTS_ONLY` tokens in Claude Code themes**

Tokens named `<color>_FOR_SUBAGENTS_ONLY` define the eight named colors that Claude Code uses for subagents and parallel tasks in the transcript. `<color>` is `red`, `blue`, `green`, `yellow`, `purple`, `orange`, `pink` or `cyan`. Overriding one changes what that named color looks like. A subagent whose definition contains `color: blue` is drawn with the `blue_FOR_SUBAGENTS_ONLY` value, which this custom theme in `~/.claude/themes/` sets:

```json
{
  "base": "dark",
  "overrides": {
    "blue_FOR_SUBAGENTS_ONLY": "#38bdf8"
  }
}
```